"Sync automatically" stayed off for user-added plugin marketplaces in the Claude tab of Claude Desktop from v20.12914.0 (2026-12-31) when `disableAutoUpdates` was `true`, and `disableNonessentialTelemetry` had that effect as well. That version also carried most plugins from such marketplaces into Code sessions on the computer. Two things prevent the carry-over: a list of allowed or blocked marketplaces in Claude Code's managed settings, or a `false` value for `userPluginMarketplacesEnabled`.